**How to create a header-only environment variable credential in Python**

This procedure uses Claude Managed Agents vaults (beta, header `managed-agents-2026-04-01`) to give an agent a Notion API key that it never sees. A vault is a per-user collection of credentials, and an `environment_variable` credential exposes only a placeholder in the sandbox, with the real value substituted at egress. Self-hosted sandboxes do not yet support this credential type.

1. Issue a key that carries only the permissions the agent's task requires. Whatever the key permits, the agent can do, so surplus permissions raise the possible damage if it acts unexpectedly.
2. Add the credential to an existing vault with the Python SDK:

```python
env_credential = client.beta.vaults.credentials.create(
    vault_id=vault.id,
    display_name="Notion API key for sandbox",
    auth={
        "type": "environment_variable",
        "secret_name": "NOTION_API_KEY",
        "secret_value": "ntn_your-secret-here",
        "networking": {
            "type": "limited",
            "allowed_hosts": ["api.notion.com"],
        },
        "injection_location": {"header": True},
    },
)
if env_credential.auth.type == "environment_variable":
    location = env_credential.auth.injection_location
    print(f"header: {location.header}, body: {location.body}")
```

3. Read the output, which is `header: True, body: False`. The `injection_location` object selects the request parts that receive the secret. On create, a field left out of a supplied object becomes `false`, which is why `body` is off. Dropping the whole object would have switched on both locations. Responses always report both fields with resolved values.
4. Exercise the key in a session. A successful create call says nothing about whether the key works, because the value is saved as supplied and first validated at session runtime. A bad key shows up as an authentication or downstream error that is emitted while the session keeps going.